**Q: I'm fairly new to the Claude API and want to see how much each person in my organization has cost over some stretch of time. Is there an endpoint for that?**

Yes. The Claude API reference has a page called User Cost Report, under its beta organization analytics endpoints. The operation there is named "Get Per-User Cost", and you call it with a GET request:

```
GET /v1/organizations/analytics/user_cost_report
```

It returns cost broken down per user, expressed in USD, across a date range. Note the endpoint's status before you build on it: the documentation labels it [Legacy], and its full description reads "[Legacy] Get per-user cost in USD across a date range."